The worker-classification skill in Anthropic's employment-legal plugin names five kinds of test used to classify workers. It notes that jurisdictions commonly use one or more of the following: an ABC test, an economic-realities test, a common-law right-to-control test, a hybrid, or a purpose-specific statutory test. The skill says of itself that it does not state the law, and it requires every test formulation to come from current research for the applicable jurisdiction.